A mid-conversation system message is an entry with `role: "system"` appended to the `messages` array of a Claude Messages API request, at the point where a new instruction starts to apply. On Amazon Bedrock (bedrock-runtime) the feature is available with one condition attached: the request has to go through InvokeModel. Converse does not offer it. Within InvokeModel, support is further limited to the Claude models listed for that platform, such as Claude Opus 5.6 and Claude Sonnet 5.6.